**One-page briefing for an engineering director: interleaved thinking**

**What it buys us.** Our replenishment agent chooses each step from what the previous lookup returned. Interleaved thinking, a Claude Platform feature on models such as Claude Opus 5.6, lets Claude reason again after a tool result, so the agent revises its plan to fit its findings and does not simply execute the plan it began with.

**An illustration (made up).** The question is whether product MUG-7 sells out before a reorder lands.

- A `get_record` lookup returns stock 140, with sales of 20, 35 and 61 across three weeks.
- Reasoning only up front, Claude fetches supplier SUP-2 at once, finds a 2-week lead time, and says the stock should last.
- Reasoning between calls, Claude observes rising sales that an average would understate, fetches the same supplier, works out that 2 weeks of this growth need more than 140 units, and forecasts a likely sell-out in week two.

**Where we can run it.** The feature is stable on the Claude API, Microsoft Foundry, Claude Platform on AWS, Amazon Bedrock, Amazon Bedrock (bedrock-runtime), and Claude Models on Google Cloud, whether Anthropic managed or Google managed.

**The exception to watch.** On all of those platforms, Claude Haiku 4.5 (`claude-haiku-4-5-20251001`) and Claude Opus 4.5 (`claude-opus-4-5-20251101`) interleave only through extended thinking combined with a beta, whose header is `interleaved-thinking-2025-05-14`. Extended thinking is deprecated, so building on either model ties us to a deprecated feature.

**Data retention status.** Interleaved thinking is eligible for zero data retention (ZDR). Restrictions apply to Covered Models.

**Recommendation.** Build the agent on Claude Opus 5.6, which is not subject to the beta condition.